A finished browser interface whose "dumb" components connect to real MCP and Inspector Core interfaces is the first thing the Model Context Protocol community's Inspector V2 Working Group aims to deliver, with the end of Q1 as its target date. Inspector Core here means the shared code that all Inspector front-ends draw on for protocol interfaces. This deliverable is the Web Inspector UI, written in TypeScript with Mantine, and the charter lists Cliff Hall and Ola Hungerford as its owners.